**Beginner question: my request has `fallbacks` configured and the turn paused. Which model picks it up when I resume?**

Whichever model paused. For a Claude API request that combines server-side fallback with Resumable Messages (beta, header `resumption-2026-10-08`), the model that was working at the pause continues the turn. If your original model had refused earlier and the fallback model was the one that paused, the fallback model carries on.

You don't select it by editing the request. Keep `model` and `fallbacks` the same when you resume. For example, a turn requested with `model` set to claude-sonnet-5-6 is resumed with claude-sonnet-5-6 still in that field. Be aware that the resuming request itself doesn't fall back if Claude refuses it.